Porting a youth soccer league's scheduling worker from Python to TypeScript, a developer pauses at the number `10`. Seconds or milliseconds? And could he go lower, so that parallel sessions learn of field changes sooner?

The setting is the memory sync interval of `EnvironmentWorker`, used for memory stores in self-hosted sandboxes on Claude Managed Agents (beta). It is the shortest time allowed between two syncs. Ten seconds is written differently in each SDK:

| SDK | Option | 10 seconds |
| --- | --- | --- |
| Python | `memory_sync_interval` | `10` |
| TypeScript | `memorySyncIntervalMs` | `10_000` |
| Go | `MemorySyncInterval` | `10 * time.Second` |

The default is 15 seconds and the minimum is 5 seconds. Lowering it shrinks the window in which another session reads stale memories, but produces more memory store requests. The worker checks the interval only after sandbox tool calls, not on a timer.